A missing tool category does not stop a sub-agent in an Agent SDK workshop breakout (`anthropics/agent-sdk-workshop`, Python). The sub-agent runs anyway, with nothing to work with, and the sign of trouble is a warning that the runner prints on detecting it. The fix is to match `TOOL_CATEGORIES` to `SUBAGENTS` in `config.py`. Enable `ops` for `procedure_runner`, `knowledge` for `verifier`, and at least `knowledge` for `researcher`. No category is required by `writer`, `classifier` or `summarizer`. The configuration below has the problem, since `knowledge` is absent:

```python
TOOL_CATEGORIES = ["support"]
SUBAGENTS = ["verifier"]
```